**Which messages end `claude mcp add --web`, and which let it run on**

In Claude Code, `claude mcp add --web <name> <url>` adds a remote Model Context Protocol (MCP) server to your claude.ai account as a connector. It needs a claude.ai login and v2.1.330 or later on Pro, Max, or Ultra, or v2.1.332 or later on Team or Enterprise. Most of its messages end the command. A smaller group are notices, and the command carries on after printing them.

`Claude Code couldn't check the claude.ai connector directory` is one such notice. The link that follows opens the custom connector form, even when the server has a directory listing, so read the name and address carefully before adding it.

Two notices concern things that already exist. After `Your claude.ai account already has a connector`, watch what claude.ai says: if it reports that the address is already added, connect that connector. `MCP server has the same address` points to a server in your Claude Code configuration. Interactive sessions go on using that configured server, and the connector takes over only after you remove the server or turn it off.

Two more appear while you work in the browser. `isn't connected yet` asks you to finish on claude.ai, using the account and organization that Claude Code is signed in to. `Claude Code can't tell yet whether` asks you to press Enter when you're done there.

One exception changes how you read `isn't connected yet`. If the message opens with `Stopped waiting`, the command has ended. The wait lasts up to 10 minutes, and for `Stopped waiting after 10 minutes` you follow the rest of the message.